A hardware store's contractor portal converts a pasted materials list into an `Order`, a Pydantic class, over a streamed request to Claude. The next step submits that object to the warehouse, so the developer wants a loud failure whenever the reply ends without a usable order.

In version 1.x of the `anthropic` Python SDK, the `messages.stream()` helper covers this. It accepts the class as `output_format`, and `get_final_message()` returns the finished message:

```python
with client.messages.stream(..., output_format=Order) as stream:
    message = stream.get_final_message()
if message.stop_reason != "end_turn":
    raise RuntimeError(f"No structured output: {message.stop_reason}")
order = message.parsed_output
```

The check has to come before the last line. When `stop_reason` is anything other than `"end_turn"`, there is no structured output, so the code raises and reports the reason. Pass the class itself here: on 1.x this helper raises `TypeError` if `output_format` is a raw dict.